**Some of our Claude API eval sets have tags on their cases and some don't. Does that change how I pick cases to review by hand?**

It changes the sampling method but not the sample size. Draw 20 to 50 cases either way. When the cases have a first tag, `tags[0]`, stratify across it, meaning that you draw from each group the tag defines. When no such tag exists, sample uniformly at random. Apply the per-case quality checks to that sample, for example whether the success criteria are unambiguous and whether a reference answer passes the grader. Have a person read a handful of raw cases too, since a second pair of human eyes catches things that no checklist does.